One search in a genealogy app can bring back dozens of parish-record transcriptions, and Claude often makes further calls after reading them. The developer wonders which of the app's tool outputs deserve special treatment.

The large ones do. With the SDK tool runner (beta), adding `cache_control` to a tool result enables prompt caching on it. That is particularly useful when a tool returns a lot of data, such as document search results, that should be cached for subsequent API calls. In the Claude Python SDK:

```python
for message in runner:
    tool_response = None
    if message.stop_reason == "tool_use":
        tool_response = runner.generate_tool_call_response()

    if tool_response is not None:
        for block in tool_response["content"]:
            if block["type"] == "tool_result":
                block["cache_control"] = {"type": "ephemeral"}
        runner.append_messages(message, tool_response)
```

`runner` comes from `client.beta.messages.tool_runner`. The method varies by language, and the C# runner currently provides no hook for altering the `tool_result` block.